**Letting only some people build design systems**

An organization on a Claude Enterprise plan may want its brand team, and not every member, to create design systems in Artifacts. Custom roles handle this. Open the role, go to its Capabilities tab, and look under Artifacts for the switch to turn on for roles that should create them and off for the rest. That switch is named Design systems.